**Tool calling in MCP sampling: the schema of SEP-1577**

Sampling is the Model Context Protocol (MCP) feature in which a server asks the client for a model response through the `sampling/createMessage` method. SEP-1577, "Sampling With Tools", created on 2025-09-30, added tool calling to it. The proposal has Final status and is a historical record of the accepted design, so the current MCP specification is the authority for present-day requirements.

The first change concerned capabilities. `ClientCapabilities.sampling` gained two optional objects. A client that declares `context` allows `includeContext` values other than `"none"`, and a client that declares `tools` allows requests to carry `tools` and `toolChoice`.

The second change was the pair of optional request parameters themselves. `tools` is an array of the existing MCP `Tool` type, and `toolChoice` uses a new interface:

```typescript
interface ToolChoice {
  mode?: "auto" | "required" | "none";
}
```

Messages changed third. `SamplingMessage` had been a single interface with one text, image or audio block and a `Role`. It became the union `UserMessage | AssistantMessage`. Both kinds may hold text, image and audio. Only assistant messages may hold `ToolUseContent` (a tool call), and only user messages may hold `ToolResultContent` (its outcome). In either kind, `content` is one block or an array of blocks.

The result type followed the same pattern. In `CreateMessageResult`, `content` became `AssistantMessageContent | AssistantMessageContent[]`, `role` was fixed to `"assistant"`, and the optional `stopReason` became `"endTurn" | "stopSequence" | "toolUse" | "maxToken" | string`. Until then `stopReason` had been an open string, with `endTurn` as the only example value in the specification.